Amara maintains a large legacy codebase and wants Claude Code to trace every use of an old billing function. She doesn't want dozens of file reads filling her main conversation, and she wants a ceiling on how long the investigation can go on.

Claude Code's Agent tool fits this job. It spawns a subagent, a helper that runs in a separate context window, works through its task autonomously, and then returns its result to the parent conversation. The parent sees only that final result, not the subagent's intermediate tool calls or outputs. Anything Amara's main conversation needs from the search should therefore appear in the subagent's final result.

For the ceiling, she sets `maxTurns` in the subagent definition, which caps how many turns that subagent runs.